**Decision guide: existing rollup rules in TRES Finance**

Before proposing a new rollup rule (a rule that merges repetitive sub-transactions into one entry per day or month), the `tres-rollup-rules` skill in the TRES Finance plugin for Claude Code checks the rules that an organization already has.

*An Active or Pending rule already covers the same (account, assetKey, direction) tuple.* Skip that tuple.

*An existing rule matches very few sub-transactions today.* Do not conclude anything yet. The skill warns never to judge a rule by its current match count alone. A rule that has been running has already rolled up its pool, so the live, non-rollup sub-transactions left over are just the recent unprocessed few, and a hard-working rule looks idle. Count the rollups that the rule produced:

```graphql
subTransaction(type_In: ["rollup","rollup_fee"], typeId: "<rule_id>")
```

Call the rule ineffective only if both conditions hold: it has produced about nothing, and it matches about nothing now.

*A candidate overlaps an Active or Pending rule, or another candidate.* Overlap arises when two rules share wallet, asset key, platform and direction and their filters are non-disjoint. Note it in the report and keep the candidate. The skill's reasoning is that the engine handles rules deterministically by id, so the same rule always claims a shared sub-transaction. Adjust only if the user prefers cleaner separation, and do not drop a candidate on overlap alone.

*The Active and Pending rule names follow a pattern.* Infer it (separator, field order, casing, and how direction, fees and interval are written) and name the new rules the same way.